**Q: For a company-wide call dashboard on Zoom Phone, I believe the classic scope is `phone_call_log:read:admin`. Correct?**

A: Correct. In the classic OAuth scopes reference that ships with the Zoom plugin (`partner-built/zoom-plugin` in `anthropics/knowledge-work-plugins`), `phone_call_log:read:admin` is described as "View all users' call history information." Seven APIs come with it. Two work at the account level: Get account's call history and Get account's call logs. The other five are Get call history, Get call history detail, Get call log details, Get call element and Get user's call logs. The user-level `phone_call_log:read` scope, which covers only the user's own history, does not list either of the two account-level APIs.